**Q: Beginner here. People say to "hold" the `wait` call when using async tools with the Claude Messages API. What does holding mean in practice, and when do I stop?**

Holding means leaving the `wait` call unanswered for a while. You simply don't send the next request yet. Nothing stays open in the meantime, because the response containing the call has already returned.

Hold it when one of your tool calls is still running (its latest result had `status: "running"`) and `wait` is the only call in the response. Stop at whichever of these comes first:

1. A running call has a result to send.
2. The user sends a message.
3. The time limit passes, which is the smaller of Claude's `timeout_seconds` input and the wait tool's `max_wait_seconds`.

Then answer the call with an ordinary `tool_result` block.